A warehouse company is designing an assistant that looks up stock levels through an MCP server, a server that exposes the company's inventory tools to Claude. A developer sketching the connection assumes that everything on the first-party Claude API carries over to Claude Models on Google Cloud (Anthropic managed), where the company plans to deploy.

One connection option has to come off the sketch: MCP tunnels are not supported on Claude Models on Google Cloud (Anthropic managed). This platform is operated by Anthropic and generally matches the first-party Claude API, but MCP tunnels are one of its exceptions. The status is a plain no, which differs from "beta" or "unconfirmed", so testing is not the next step.

The developer should design the inventory connection without MCP tunnels. When a platform lacks a feature, the two routes are the first-party Claude API surface or a different approach.